The Excel cell-edit collision count and the Word document-edit counts are examples of counters that the Claude for M365 add-in keeps out of custom OpenTelemetry collectors. They are not sent there, and they do not appear on spans. Only one of the add-in's counters is an exception: `office_agent.token.usage` is emitted as a span event on `agent.stream` spans whose model calls complete. This applies to collectors run by Claude Enterprise organizations and by direct-provider deployments.